**/schedule in Claude Cowork**

Typing `/schedule`, or opening Scheduled in the Cowork sidebar, creates a recurring task in Claude Cowork. This example runs the `/performance-review` skill from the Human Resources plugin:

```
/schedule Every Monday at 9am, if a new quarter folder exists under Reviews, run /performance-review for everyone in team-roster.md and write each draft to Reviews/<quarter>/<name>.md.
```

The drafts are built only when a new quarter folder is present, and the evidence-linked results are ready before review season opens.